**`task_budget` and `max_tokens` are independent**

`task_budget` and `max_tokens` are orthogonal parameters of the Claude Messages API. The first, a beta feature on supported models (header `task-budgets-2026-03-13`), is an advisory cap covering the full agentic loop, which may span many requests. The second is a hard cap on the tokens generated in each individual request. Neither value has to be at or below the other. A request to Claude Opus 5.6 can, for instance, pair `max_tokens=128000` with a `task_budget` whose `total` is 64000.